**Q: How do you size `max_tokens` for schema-constrained JSON? I measured my largest real reply at roughly 3,000 tokens and added 10%.**

Ten percent is too little headroom. For Claude API structured outputs (`output_config.format` or `strict: true` tools), allow about twice the expected output, so around 6,000 in your case. Output that is never returned to you can count toward the limit, which means the replies you measured may understate what the request consumes.

Watch for `stop_reason: "max_tokens"` in responses. It tells you the limit was hit, the output may be incomplete, and `max_tokens` needs to go up. Checking `stop_reason` before parsing keeps a partial JSON document from reaching the rest of your code.